A game developer leaves several shell commands running in the background of Claude Code while he edits level scripts, and his machine is often short of memory. He wonders whether those quiet background commands will be left alone, because he wants them kept around.

Claude Code 2.1.193 added automatic memory-pressure reaping for idle background shell commands. Reaping here means clearing those commands away, and the feature targets background shell commands that are idle when memory is under pressure. It happens automatically, with nothing to switch on.

A developer who wants the idle commands left in place can disable the behavior with an environment variable:

```bash
CLAUDE_CODE_DISABLE_BG_SHELL_PRESSURE_REAP=1
```

With that set, the reaping introduced in 2.1.193 is turned off.